**Q: I saw AnythingMCP in the Claude marketplace. What does it actually do?**

AnythingMCP takes the APIs that a business already runs on and turns them into MCP tools, meaning tools that Claude can use. You don't write a connector yourself. According to its marketplace listing, there are two routes. The first is a catalog of 180+ ready-made connectors, each added with one click, for systems such as weclapp, DATEV, Odoo, Etsy and Shopware. The second covers systems outside that catalog: AnythingMCP can turn any REST, SOAP, GraphQL or SQL API into MCP tools.